**How many calls does it take to turn off Google's retention and sharing?**

Count the combinations of project, Claude model, and endpoint in which Google's data retention or data sharing is on. A project with either setting on for three models at one endpoint needs three calls before Enterprise Frontier Safeguards (EFS, beta) is turned on. Every call uses its endpoint's own host and location, such as `aiplatform.us.rep.googleapis.com` with `us`. Organizations in the Cyber Verification Program ask their account team before any change. The repetition follows from the scope of the `setPublisherModelConfig` request on Google Cloud, which covers a single model.